**`claude` not found on my Mac. What's the first thing to check?**

Confirm that the Claude Code program exists before touching your PATH. On macOS or Linux, run:

```bash
ls -la ~/.local/bin/claude
```

A listing for the file means the program is there, and your PATH is the next thing to check.

`No such file or directory` means there is no native install, the kind the Claude Code installer places in `~/.local/bin`. What you do next depends on how you set things up. If you haven't installed Claude Code any other way, install it now. If you installed it another way, such as with npm, Homebrew, or a Linux package manager, check for conflicting installations instead.